"Stop at the first failure" is the execution rule for a batch action, a response with several `tool_use` blocks from Claude's computer use toolset (`computer_toolset_20260801`). As soon as one action fails, the application runs none of the blocks after it. Stopping applies to execution only, because each block still receives a `tool_result`. Actions that had already succeeded return their normal results, and the failed one returns `is_error: true` plus a text description of what went wrong.